**Four misconceptions about keep-tail compaction**

Keep-tail compaction is a beta pattern on the Claude API (header `compact-2026-09-04`). Older turns are summarized into a compaction block, and recent turns, called the tail, are sent after it verbatim. Developers new to it often hold one of these beliefs.

**"It needs a separate workflow."** It doesn't. Start from the standard on-demand compaction loop, which sends the whole history for summary and replaces the history with the result. Two things differ: the set of messages placed in the compaction request, and what follows the block that comes back. The `stop_reason` check carries over, as do the rules for continuing from a summary and all requests made after the history is swapped.

**"A setting controls the size of the tail."** The API has no such parameter. Your application selects a position in its history. Messages earlier than that position are compacted, and the message at that position and all later ones are retained.

**"Kept turns should be cleaned up before resending."** They should not. The follow-up request begins with the returned block, continues with the kept turns precisely as the history holds them, and ends with the new `user` message. Thinking blocks are part of those turns and go along. On a model with preserved thinking, that thinking stays valid only under certain conditions, one of which limits where the cut may fall. A cut between a reply and the next `user` message satisfies that one.

**"Keeping more costs nothing."** Nothing in the tail is shortened. Each additional kept turn returns to Claude in full and reduces the room that compaction frees.